Route A of the Binder Gauntlet guide, in Anthropic's anthropics/life-sciences repository, runs Claude Code on a GPU machine the user controls to design de novo miniprotein binders. Once the design brief is pasted, the guide says, Claude reads the target structures and `TOOLS.md`, the one-page file that states where GPU work runs and how to call each tool. Claude reports its chosen binding site within a few minutes. It then runs the controls, a reference panel of known binders and non-binders, through the screen and starts the first generator batches. The user does not need to watch but should answer any question Claude asks.